An esports league has a rule for its infrastructure: a change happens through a pull request or not at all. The tools engineer wants Claude's model and instructions in the tournament Slack channels to follow that rule too, but anyone with access can still adjust them by hand.

Claude Tag read-only mode makes the pipeline, meaning the scripts or Terraform configuration that call the Claude Tag API, the main source of settings. Once an organization owner enables **API / Terraform read-only mode** (claude.ai, Claude Tag's **Slack** page, **Advanced** tab), claude.ai and Slack refuse manual changes to setting values such as instructions and the model.

"Main" is not "only." The Claude Tag read-only mode rules list exceptions, such as editing what a Claude Tag Bundle holds; Bundles give Claude access to things like repositories. The API is in beta, for Claude Enterprise organizations only.